# Decision guide: should server-side Auto mode checks be on or off?

In Claude Desktop on third-party (3P) with an LLM gateway, the boolean key `inferenceGatewayAutoModeServerChecks` (**Server-side Auto mode checks**, since version 4.16336.0) sends session details so that your provider can check risky actions. The choice depends partly on timing, because the behavior changes when Anthropic ends a built-in check of risky actions.

**If you turn it on.** Auto requests, and Manual requests from the Claude tab, carry an `anthropic-beta` value and `safeguards`. The `safeguards` content is session details such as rules, folder paths and a user name. Your gateway must pass these through unchanged.

**If you turn it off.** Manual shell commands in the Claude tab go unchecked. Other risky actions are reviewed by the built-in check, but only until Anthropic ends it. From that point, apps ignore the off value for those other actions. This is why the key is deprecated for Auto mode: off will cover only shell commands outside Auto mode.

**What else changes when the built-in check ends.** Wherever Auto mode is allowed, other modes can also send the `anthropic-beta` value and the session details, for browser actions.

| Goal | Setting to use |
|---|---|
| Have the provider check risky actions in Auto requests and Claude tab Manual requests | `inferenceGatewayAutoModeServerChecks` on |
| Keep session details from your provider in Code | **Allow Auto mode** off |

The second row reflects the deprecation: `inferenceGatewayAutoModeServerChecks` is deprecated in favor of **Allow Auto mode**, so that setting is the one to turn off for Code.